**Figma or GitHub connector for a prototype?**

*For a clickable prototype in Claude Cowork, why would I connect both Figma and GitHub? They seem redundant, since both hold our design system.*

They do different jobs. The Figma connector reads your published components and variables, which is how the prototype ends up using the real library. The GitHub connector pulls your design-system package, so the markup Cowork generates matches what engineering ships. Figma supplies the design side and GitHub supplies the code side. Both are set up in Claude Cowork under Customize → Connectors, where connectors link Cowork directly to your systems.